Querying keyword and ASIN data, analyzing how campaigns perform and how profitable they are, and drawing insights from listings and rank tracking can all be done from inside Claude, using data held in a user's own Helium 10 account. The integration that offers this is the Helium 10 plugin, which appears among the plugins in the Claude marketplace and works only with an active Diamond plan.